Assignments can come from two kinds of places when Claude refreshes a user's task list. Inside a repo, it lists the user's GitHub Issues with `gh issue list --assignee=@me`. Where an MCP is available for a project tracker (Asana, Linear and Jira are the examples given), it pulls from there. Only open or in-progress tasks assigned to the user are fetched, and with no source available the run moves straight to stale-item triage. These instructions form the sync step of the `update` skill in Anthropic's productivity plugin, in anthropics/knowledge-work-plugins.